When TaskUpdate assigns or starts a task and agent teams are on, an app may need to know which unfinished tasks still stand in that task's way. Since version 0.3.353 of the Claude Agent SDK for TypeScript, their IDs arrive in the tool's `tool_use_result` under the optional field `openBlockers`. Nested subagents gained something in the same release: the result of a subagent launched by another subagent began to carry `tool_use_result`.